An administrator at a seed-catalog business provisions a clean jump host to update the planting-advice agent on a Kubernetes cluster. It holds the new `.tar.gz` archive and little else, and he asks which tools to add.

An upgrade of self-hosted Claude Managed Agents to 0.20.0 needs two more on that machine. The first is `age`, the encryption tool that the backup commands use, at version 1.4.0 or later. Docker Compose deployments need it too.

The second, for Kubernetes deployments, is `pg_dump`. Its major version has to be the same as the database server's, which is 16 or later. If the server runs major version 16, the host needs `pg_dump` 16, because a mismatch can make a restore fail. He should also confirm ahead of time that `pg_dump` can connect to the database from that host.